**Why a plugin install ignores a per-host proxy rule**

A backend developer's company uses a PAC (proxy auto-configuration) script that sends different hosts to different proxies. In a Code session of Claude Desktop on 3P, a plugin install goes out through the proxy meant for the model gateway, not the one the script names for the plugin's host.

This is expected. The agent, the Claude Code engine behind each session, has one proxy: the single proxy resolved for the inference endpoint. In Code sessions, that proxy also carries the agent's web fetches, plugin installs and its own remote MCP connections. In the Claude tab, it carries the agent's remote MCP connections to servers that a marketplace plugin or a user-added plugin bundles.

He asks the network team to allow those hosts on the inference proxy. Web Fetch in the Claude tab and remote managed MCP servers differ, since the app makes those connections through the app proxy.